In a Helm install of the Claude Enterprise MCP tunnel stack that uses a setup token or your own certificate authority (CA), `mcp-tunnel-cert-renew` names the CronJob responsible for server certificate renewal. Set an alert on its failed Jobs, and print the certificate's end date with this command, changing `mcp-tunnel` if the install has another name:

```bash
kubectl -n mcp-tunnel get secret mcp-tunnel -o jsonpath='{.data.tls\.crt}' | base64 -d |
  openssl x509 -noout -enddate
```